`onOneWayAudioRawDataReceived(AudioRawData* data, uint32_t node_id)` is the Zoom Meeting SDK callback that delivers the audio of an individual participant, as opposed to the mix of everyone. It is overridden in a subclass of `IZoomSDKAudioRawDataDelegate`. The meeting-bots guide in the partner-built Zoom plugin (anthropics/knowledge-work-plugins) calls it useful for speaker identification, and its example passes both arguments to a speaker identifier.

```cpp
void onOneWayAudioRawDataReceived(AudioRawData* data, uint32_t node_id) override {
    speakerIdentifier.process(node_id, data);
}
```